Marking tool definitions `defer_loading` behind tool search avoids the cost of carrying definitions that go unused. Anthropic measured this on August 19, 2026, with a 20-issue triage job on Claude Sonnet 5 and prompt caching on. With the added definitions deferred, a run cost $0.55 to $0.56 at every catalog size from 7 to 502 tools. With all definitions loaded, the cost climbed from $0.55 at 7 tools to $1.02 at 502, although no added tool was ever called. At the largest size, deferral was 45% cheaper.